Lucía lives in a time zone that makes live calls difficult, so she has been asking friends to relay what happens at Model Context Protocol (MCP) governance meetings. She also wants assurance that concerns actually travel upward.

The MCP Governance Working Group (WG) addresses both points in its six-month success criteria, dated by 2027 Q2 on the assumption of charter approval in November 2026. The first is that the GitHub Discussions category "Meeting Notes - Governance WG" is live, with notes posted from every monthly working session that is held. That category is where Lucía should read. The second is that the group's Lead attends the monthly meeting of Core Maintainers plus Working Group and Interest Group (WG/IG) leads at least 4 times. The Lead carries community concerns needing Core Maintainer attention to that meeting, in an advisory, non-binding capacity.